An online shop classifies support tickets with Claude. Accuracy is fine, but the bill is too high, and the developer worries that cheaper settings will quietly make the labels worse.

A hillclimb, the loop of changing a Claude-powered app and rerunning a fixed eval, handles this as a goal of its own: cut cost per request while holding the headline quality metric within noise of the baseline. The baseline is the starting version's score, and noise is the run-to-run variation in that score. Accuracy does not have to rise, but it must not fall outside that band. The same rule applies when the goal is to cut latency. The goal is recorded in the loop's `_state.json` file, with the held metric under `hold`:

```json
"goal": {"target": "cost_usd", "direction": "lower", "hold": ["accuracy"]}
```